# Support reply: "Can my Amazon Bedrock agent use an advisor?"

**Ticket.** A developer runs Claude Managed Agents on Amazon Bedrock and wants the agent to ask a second model for a plan before it starts work. They plan to add this block to the agent definition:

```json
{
  "multiagent": { "type": "multiagent_20261001" }
}
```

**Reply.** Neither part of that plan is available on Amazon Bedrock. There, the `multiagent` block accepts the `coordinator` type and no other, and advisor models aren't offered. Multiagent orchestration is also in beta, with the beta header `managed-agents-2026-04-01`, on the Claude API, Claude Platform on AWS and Claude Models on Google Cloud (Anthropic managed).

The `multiagent_20261001` type lets a single agent use subagents, dynamic workflows and an advisor together, with a separate on/off setting for each. Your one-line block leaves `subagents` and `workflows` enabled, along with `inline_agents` under both. That setting covers agents defined by the agent itself or by a workflow.

An advisor is a model consulted mid-turn for guidance, such as planning an approach or reviewing work. No thread other than the session's primary thread can consult it, so subagents have no access. Each consultation is charged at the advisor model's rates.

Confirm that your agent's model is supported:

- **Opus:** claude-opus-4-5-20251101, claude-opus-4-6, claude-opus-4-7, claude-opus-4-8, claude-opus-5, claude-opus-5-5, claude-opus-5-6
- **Sonnet:** claude-sonnet-4-6, claude-sonnet-5, claude-sonnet-5-5, claude-sonnet-5-6
- **Haiku:** claude-haiku-4-5-20251001, claude-haiku-5-5
- **Fable:** claude-fable-5, claude-fable-5-1, claude-fable-5-2
- **Mythos:** claude-mythos-preview, claude-mythos-5, claude-mythos-5-1, claude-mythos-5-2